Seven tiers of access, worked through in a fixed order, are how Claude for Manufacturing reaches a plant system whose vendor supplies no MCP (Model Context Protocol) connection. Vendor MCP is the top tier and community MCP comes second, followed by a scoped API wrapper in third place and a read-only database view in fourth. The plugin skill that works down this ladder is custom-connector.